**I'm new to C and just added the Clangd LSP plugin to Claude Code. What kinds of things can I ask Claude now?**

The plugin's marketplace listing says that Claude gains access to enhanced code understanding once Clangd LSP is in place, and it offers two sample questions. One is "What's wrong with this function?", which suits a moment when a piece of your C code misbehaves. The other is "Find all references to this struct.", which helps when you want to see everywhere a data type is used. That understanding comes from clangd, the official LLVM/Clang language server, which the plugin integrates into Claude Code and which must be installed on your system.